# Briefing: How the re:Invent 2025 Coding Agent Demo Constrains Its Agent

**Subject.** Anthropic's `riv2025-long-horizon-coding-agent-demo` runs an autonomous agent that writes applications from GitHub issues. The repository is archived and receives no security patches, and its README advises reviewing the IAM policies, command allowlist and test-verification gates against your own threat model before deploying to any account that holds real workloads or data.

**Enforcement point.** Each Claude SDK tool call passes through `PreToolUse` and `PostToolUse` hooks defined in `src/security.py`. Bash commands are handled by `bash_security_hook` and file operations by `universal_path_security_hook`. According to the repository's onboarding guide, this is the single enforcement layer, and no other code path can bypass it.

**Evidence before a pass.** The agent tracks passing and failing tests in `tests.json`, at the root of the generated app. Before it marks a test as passing, it must Read a screenshot file, or a `-result.txt` file when the test is a backend test. The function `_validate_test_result_modification()` in `src/security.py` enforces the rule. Bash commands cannot change `tests.json`; only the Edit tool can, and only after the evidence has been read.

**Incentives.** The system prompt divides work into phases: CDK and stubs in Phase 2a, a wait for CI/CD, full handlers in Phase 2b and the frontend in Phase 3. Phase completion motivates the agent, rather than instructions alone. The guide names "incentives over instructions" as the most important design lesson in the codebase.

**Where to look.** The guide ranks `src/security.py` third on its reading list and says to understand it before touching anything else. Fourth is `src/config.py`, which holds the model default, ports, bash command allowlists and blocked patterns. Ahead of both come the orchestrator `bedrock_entrypoint.py` and the roughly 2000-line `claude_code.py`.